**`CLAUDE_CODE_DISABLE_DEFERRED_TOOL_RESUME`**

`CLAUDE_CODE_DISABLE_DEFERRED_TOOL_RESUME` is a Claude Code variable that arrived in version 2.1.328 on November 19, 2026. It is meant for a host that runs Claude Code, and it concerns deferred tool calls, meaning tool calls that a hook deferred. The variable let the host stop `claude -p --resume` and `--continue` from running such a call.